To save install time, a researcher named Elif keeps prebuilt Python wheels in her repository, downloaded for her ARM laptop. A Claude Code cloud session picks up the project, and those wheels don't suit the machine it runs on.

The mismatch is in platform. In an Anthropic-hosted environment, every session's VM runs Ubuntu 24.04 on x86_64, whatever operating system and CPU architecture she uses locally. When a dependency provides precompiled binaries, the build to use is its x86_64 Linux one, which matches the VM. Prebuilt Python wheels are one case, and Ruby gems with native extensions are another.

Elif switches the cloud session over to the x86_64 Linux wheels. This guidance covers Anthropic-hosted sessions; sessions routed to a self-hosted environment run on the organization's own runners.